A technical writer on Anthropic's staff has a personal workflow worth sharing and asks what it takes to get it into claude-code-playground. The repository's CONTRIBUTING.md lays out four steps, all carried out in the private source repository, where only Anthropic staff add new entries.

First, she copies `_template/README.md` into a new folder under the right directory, using the directory map in the root README to choose it. Second, she works through every item in `_template/PREFLIGHT.md`; if any item is not a clear yes, she stops and asks before opening a pull request. Third, she runs the private repository's pre-flight scan locally. Fourth, she opens a pull request using the pull request template, and CI then runs the same scan plus a secret scan on it.